**Q: I was about to mount my Claude tunnel proxy config under `/etc/mcp-proxy/`, going by the service name. Is that right? Also, which image do I pull?**

The path is different. In the Docker Compose quickstart for MCP tunnels on Claude Platform (research preview), the config lands at `/etc/mcp-gateway/config.yaml` inside the container. The image is `us-docker.pkg.dev/anthropic-public-registry/images/mcp-proxy`, pinned by digest:

```yaml
services:
  mcp-proxy:
    image: us-docker.pkg.dev/anthropic-public-registry/images/mcp-proxy@sha256:d243d30642d39857a0579e465cb3b9bf3ae7c1141e83143bb6856777a31467a5
    volumes:
      - ./config/mcp-proxy.yaml:/etc/mcp-gateway/config.yaml:ro
      - ./data:/data:ro
    restart: unless-stopped
```

Both mounts end in `:ro`, making them read-only. The second one exposes your local `./data` folder, which holds the proxy's TLS certificate and key, as `/data`.